**Q: I'm new to looking after our Fibery workspace and it feels messy. What kinds of problems can the Fibery plugin for Claude look for?**

A: The component for that is `fibery-health`, one of two included in the Fibery plugin in the Claude marketplace. Its listing says that it checks the health of a Fibery workspace or Space, including how it is built. On that structural side, the problems it looks for include:

- copied, test and empty Spaces and databases
- missing descriptions
- status kept in selects
- wrong state types
- twin select options

The check can target a workspace or an individual Space. Building a new Space or changing an existing one is the job of the plugin's other component, `fibery-architect`.